The practice profile quality check is a step that the cold-start-interview skill in Anthropic's corporate-legal plugin (claude-for-legal repository) tells Claude to perform before finishing. Claude re-reads the profile, the plugin config it has just written, and handles three things. Any part still showing a placeholder because an answer was skipped or vague gets asked again. Any active module with no seed document (a sample such as a diligence request list) is noted, and the user is asked to supply one when available. The `*Active modules:*` line at the top of the plugin config is updated to list exactly which modules are on.